A Messages API request to Claude Opus 4.8 that set no effort level ran at `high`, as of the model's launch on May 28, 2026. Claude Code and all other surfaces used that same default for the effort parameter. Separately, the model could skip reasoning on turns that did not call for it, so it wasted fewer thinking tokens than Claude Opus 4.7 did at a matching effort level. That selective reasoning applied when adaptive thinking was enabled.